The IT administrator at a patent law firm is asked to set up patent search in the assistant for six attorneys. She needs to know whether anyone can simply switch it on, whether one shared login will do, and whose saved patents each attorney will see.

The Patlytics connector's listing in the Claude marketplace answers all three. Access is for existing Patlytics users, so the attorneys need to be Patlytics users already. Each member signs in with their own account, using OAuth as the sign-in method, which means six individual sign-ins rather than one shared credential. Results are scoped to the member's organization. When one of the attorneys lists the organization's Workspace patents through the connector, the listing reflects the firm's own organization in Patlytics.